# Worked example: following up on a meeting with Claude's Microsoft 365 connector

Dana has connected a work account to Claude's Microsoft 365 connector and wants to follow up on a product launch meeting. Several of her requests depend on *write actions*, the operations that change mail or files, which apply to a work or school account only when they are on for the organization.

**"Summarize what the meeting decided."** Claude can review meeting information in Teams Calendar and read transcripts. Microsoft blocks app access to Teams meeting transcripts by default, so this request works only after a Teams administrator has allowed it. Claude can't write to Teams Calendar at all.

**"Find the launch plan and the related email."** Both parts are searches, so write actions aren't needed. Claude can search and analyze documents across SharePoint sites and OneDrive libraries, and it can search Outlook threads, including mail in the Archive folder.

**"Update the plan and move it to the launch folder."** This needs write actions. With them on, Claude can create, update, copy, move, rename, and delete files in SharePoint and OneDrive.

**"Find a time next week and invite the team."** Finding meeting times is a read operation in Outlook. Creating, updating, or deleting a calendar event and sending invitations to attendees are write actions.

**"Send the summary and set my automatic reply."** Sending mail requires write actions, as does managing automatic replies, drafts, categories, and mail filters, or moving messages to Deleted Items.

Dana should settle one thing before the first request. In certain settings, such as **Auto**, Claude may send the mail and change the files without asking her first. To review each change herself, she sets up approval of changes in Microsoft 365 beforehand.